A junior analyst at an asset manager has a portfolio meeting tomorrow and needs a short, clean document on a company the team has never covered. The numbers have to be current, and the result has to open in Word.

The tear-sheet skill in the partner-built S&P Global plugin, found in Anthropic's anthropics/financial-services GitHub repository, is written for this job. Titled "Financial Tear Sheet Generator", it produces a tear sheet, meaning a one-to-two page company summary, tailored to the audience that will read it. It pulls live S&P Capital IQ data through the Kensho LLM-ready API MCP server and formats the result as a professional Word document.

Using it requires an S&P Global LLM-ready API subscription. The plugin is provided as-is, and its documentation tells users to always verify LLM-generated outputs for correctness, so the analyst should check the figures before the meeting.